**Can I use tool permission policies outside the Claude API?**

*We deploy on AWS and Google Cloud. I was told agent tool permissions are generally available but only on Anthropic's own API. True?*

Neither part is accurate. Permission policies for Claude Managed Agents, which control the tool calls an agent can run, are in beta behind the `managed-agents-2026-04-01` beta header. They are offered in beta on four platforms:

- Claude API
- Claude Platform on AWS
- Claude Models on Google Cloud (Anthropic managed)
- Amazon Bedrock

Some behavior differs on Amazon Bedrock. For instance, an agent toolset or MCP toolset that a request sends there with no permission policy gets `auto`, or `always_ask` where `auto` isn't available.